**Lab exercise: predict which thinking survives**

In this exercise you enable thinking block clearing, a beta context editing strategy on the Claude API, with the Python SDK. You then work out its effect on paper.

**Setup.** Here `history` is a message list that carries thinking blocks from earlier turns.

```python
import anthropic

client = anthropic.Anthropic()

response = client.beta.messages.create(
    model="claude-opus-5-6",
    max_tokens=16000,
    messages=history,
    betas=["context-management-2025-06-27"],
    context_management={
        "edits": [
            {
                "type": "clear_thinking_20251015",
                "keep": {"type": "thinking_turns", "value": 2},
            }
        ]
    },
)
```

**The history.**

1. The user asks for a trip outline, and the assistant answers with thinking (turn A).
2. The user says thanks, and the assistant replies with no thinking blocks (turn B).
3. The user asks about trains, and the assistant thinks and calls a tool (turn C).
4. The final user message holds nothing except `tool_result` blocks.

**Task 1.** Which thinking remains? A message of pure tool results extends the current turn, so C is still in progress and takes the first of the two places. B takes the second, because turns count even when they have no thinking. C keeps its thinking and A loses its own.

**Task 2.** Raise the value to 3. The last three assistant turns, the one in progress included, are A, B and C, so nothing is removed.

**Task 3.** Set the value to 1 and add a line of text to the final message. That message no longer consists solely of `tool_result` blocks, so it begins a new turn. Thinking is cleared from all earlier assistant turns, C among them.